**One ended connection, two possible errors**

An app that keeps sending a customer's access token after the link to that customer's Claude organization has ended may not see one consistent failure. One request might be refused with a 403 and the next with a 401, or the reverse, because the order isn't fixed. Error handling for Claude Platform linked billing (beta) should therefore expect both Claude API responses in this situation: 403 `user_profile_billing_not_authorized` and 401 `authentication_error`.